`.ToParam()` is the method in the Anthropic Go SDK that turns a response from `client.Beta.Messages.New` into a value that can be appended to the `Messages` slice of `anthropic.BetaMessageNewParams`. It handles the round trip of a beta Claude API response into conversation history, for example when the beta compaction feature is in use. No `NewBetaAssistantMessage` helper exists in the SDK.

```go
resp, err := client.Beta.Messages.New(ctx, params)
if err != nil {
    log.Fatal(err)
}
params.Messages = append(params.Messages, resp.ToParam())
```